**Q: I wrote my own output style for Claude Code, but it isn't in the list when I run `/output-style` from my phone. I thought everything local was available over Remote Control?**

Your filesystem, tools, and project configuration do stay available, but this command has a limit. From mobile and web over Remote Control, `/output-style` can list and select only built-in styles. To use a custom style, select it in the session itself.

For built-in styles, the remote command works from Claude Code v2.1.269. Pass the style name as an argument, or run it with no argument to list the styles:

```text
/output-style concise
/output-style
```